A payroll-reconciliation service counts failures by looking only for error codes, and its dashboard shows none. Some reconciliations still come back unfinished after Claude's Python ran long while calling the service's timesheet tool.

Two kinds of timeout exist in the code execution tool on the Claude API, and they surface differently. Programmatic tool calling, where code in the sandbox calls the request's other tools, limits each Python cell to 90 seconds of wall-clock time. A cell that goes over produces a normal code execution result: its `return_code` is non-zero and its output contains a `detection_timeout` status message. The error code `execution_time_exceeded` is a separate signal, returned when a whole tool call passes the maximum execution time.

The dashboard should track both. It can keep watching for `execution_time_exceeded`, and also inspect ordinary results for a non-zero `return_code` with `detection_timeout` in the output.